Marina-management software from one small vendor answers boat owners' questions with Claude, and the vendor is considering moving those calls to a cloud platform. The developer would like to keep tracking model shutdowns from one calendar and needs to know where that is possible.

The dates on Anthropic's model deprecations page apply to the four platforms that Anthropic operates:

- the Claude API
- Claude Platform on AWS
- Claude Models on Google Cloud (Anthropic managed)
- Microsoft Foundry

Choosing any of these keeps that page as the reference. The dates are not guaranteed to match across all four: where one platform has a different date for a model, the page gives that date together with the platform's name, so the developer should look for such a note. Amazon Bedrock and Claude Models on Google Cloud (Google managed) are partner-operated and set their own retirement schedules.